**Three questions for gathering team feedback on a Skill**

Gathering team feedback on an Agent Skill has three steps. First, share the Skill with teammates and observe how they use it. Second, ask them three questions: Does the Skill activate when expected? Are the instructions clear? What is missing? Third, incorporate what you learn. The feedback addresses gaps in your own usage patterns. An Agent Skill here means the `SKILL.md` instructions and supporting files that Claude loads when they are relevant to a task.